**Q: Is there one place that lists the official write-ups for each Claude model? I'm new and keep landing on individual announcements.**

Yes. The Claude Platform documentation has a page titled Model cards at https://platform.claude.com/docs/en/resources/overview. It gathers links to the system cards and model cards, which are the documents that describe Claude models in detail. Coverage runs from Claude 2 up to Claude Opus 5.6 and Claude Sonnet 5.6. Each entry on the page names the model or models it covers and links to the document itself. Some entries cover a single model, such as Claude Opus 4.8, while others cover a pair or a whole family, such as Claude 4.